Ana runs a support bot and wants to name backup models in her Messages API requests, but she does not know which pairings her main model will take. Trying combinations one by one seems wasteful. The Claude API's beta Models API lists the accepted pairings up front.

In the response of `GET /v1/models`, each model has an `allowed_fallback_models` field. It holds the model IDs that this model accepts as `fallbacks[i].model` on the Messages API, where `fallbacks` is the request parameter in question. Ana finds the entry for her primary model and picks her backups from that array. If the array is empty, the `fallbacks` parameter is not supported with that model as the primary, and she leaves it out. The field can also be `null`, which her code should tolerate.